**What a tool returned to the model, as recorded in a trace**

Claude's OpenTelemetry tool spans record the tool result's `content` that is sent back to the model, in the form of a JSON string containing an array of content blocks. Plain string content is wrapped in a single `text` block. A Messages API server tool that returns one object, a `code_execution_result` for example, has that object placed in an array on the Claude API's span. Failed tool uses record their error result as well, with one exception: a failed MCP server connection on Managed Agents. The Content attribute holding this data is `anthropic.tool_result.content`.